**Design note: what is controlled at the tenant level in Claude for Government**

When an agency plans how to run Claude for Government, it helps to sort each responsibility by its reach. Anything that spans every team using the service belongs in the tenant admin portal: identity, organization routing, seats, spend caps, and product settings for the whole tenant. The people who work there manage the agency's overall deployment. The users, seats, and settings of one organization are handled by that organization's owners in the separate organization admin portal, which is the right place for anyone who manages just one organization.

**Shared settings.** The **Config** page of the tenant admin portal sets product settings for every organization at once. Locking is a separate, optional choice. Once a tenant administrator locks a setting, organizations are unable to override it, so the plan should record both the value of each setting and whether it is locked.

**Cross-organization data.** The **Admin API keys** tab is where tenant administrators create and revoke API keys with tenant-wide reach. The keys serve one of two purposes:

- streaming audit events to a SIEM (security information and event management) or log management system, covering every organization in the tenant together with tenant-level activity
- reading usage and estimated cost across organizations

The tab may instead be labeled **Compliance API keys**. In that case the keys are limited to streaming audit events, and an integration that reads usage or estimated cost cannot be built on them.